**Who can pay an invoice, change a billing method or add seats**

Suppose an Admin in a Claude Team or Enterprise organization needs more seats, wants to see an invoice, or has to update the billing method. The Admin role allows none of those actions, and the User role doesn't either. Provisioning seats, viewing or paying invoices and adding or editing billing methods must be handled by someone who is an Owner or the Primary Owner.